The log platform at a climbing-gym chain offers a blank "scheduled HTTP pull" connector, and the engineer configuring it needs two things: an address to call and a credential. The goal is to see each recorded sign-off on a security setting as an event beside the other logs.

On Claude Platform these records are Security posture activities, and they are read from the Activity Feed of the Compliance API. A security information and event management (SIEM) system gets them as events by calling this endpoint on a schedule:

```text
GET https://api.anthropic.com/v1/compliance/activities
```

The credential is a Compliance Access Key. It must cover the organization in question and have either the `read:compliance_activities` scope or the `read:org_audit` scope. One of the two is enough. The Compliance API has to be enabled, and the engineer should confirm that the organization is one that has Security posture activities.